A chord prefix in Claude Code keybindings is the keystroke that starts a chord, such as `ctrl+x` in `ctrl+x ctrl+e`. The prefix becomes available as a single-key binding once every chord that shares it is set to `null`. A chord in any active context (an area of the app where bindings apply) keeps the prefix reserved, so each one has to be unbound in the context that defines it. With only some of the chords removed, pressing the prefix still enters chord-wait mode for those that remain.